**Should I mint an `org:admin` token before calling Admin API endpoints on Claude Models on Google Cloud (Anthropic managed)?**

No. On that platform you authenticate with the platform's own credentials. They take the place of the Admin API's usual three: a Console Admin API key, an `org:admin` access token, or an organization-scoped personal or service account key. The destination changes as well. Requests go to the platform's base URL, and on Google Cloud that means the organization-level base URL.

Claude Platform on AWS follows the same pattern, with its own base URL and its own credentials. Each of the two platforms also has its own list of callable Admin API endpoints, so verify that the one you need is offered there.